**Q: Reviewing a teammate's PR. Our self-hosted Managed Agents container worker complained that it wanted the environment key, so the patch adds `ANTHROPIC_ENVIRONMENT_KEY` to the container. Approve?**

Reject it. That key opens every session in the environment, while a per-session container should be able to act on its own session only. The error points to two things worth checking instead.

First, look at the worker's version inside the image. Running without the environment key needs at least `ant` CLI 1.32.0, Python SDK 1.5.0, TypeScript SDK 0.125.0 or Go SDK 1.72.0.

Second, confirm that `ANTHROPIC_WORK_SECRET`, the session-scoped credential, actually reaches the container with the value of `work.secret`. A script spawned by `ant beta:worker poll --on-work` doesn't get it automatically and has to read it from stdin. Avoid printing the secret to logs while you check.